**Q: So I've been trying Claude Fable 5 on our repo with basically no style guidance, and wow, it has a lot to say. Elaborate PR write-ups, comments describing obvious lines... is that expected?**

Yes. Without steering, Claude Fable 5 can elaborate past what a task needs, and this is more likely at higher settings of effort, the control that balances intelligence, latency, and cost. The typical forms are:

- walking through options it isn't going to pursue
- explaining root causes at length
- writing heavily structured pull request descriptions
- adding comments that narrate what the next line of code does

You've met the last two. A short brevity instruction, such as telling Claude Fable 5 to lead with the outcome and be selective about detail, is as effective as naming each of these patterns individually.